**`disableDirectMcpSkills` in Claude Code**

`disableDirectMcpSkills` is the managed setting that governs skills from MCP servers on cloud providers in Claude Code. Version 2.1.347 added those skills, as a beta, on Bedrock, Vertex, Foundry and other clouds. They are available there only if an admin sets `disableDirectMcpSkills` to `false` in managed settings, and they are not available in `claude -p`.